**Q: Something other than Terraform may edit the same memory I manage with `anthropic_beta_bedrock_memory`. Is there a way to make my update go through only when the memory is in the state I expect?**

Use the optional `precondition` attribute. In the Anthropic Terraform provider, `anthropic_beta_bedrock_memory` manages a text document in a memory store, and `precondition` is the condition that the memory must meet for an update to apply. The condition it supports is based on `content_sha256`, the expected SHA-256 hash of the stored memory's content.

When the condition fails, the request fails with HTTP status 409 and the update doesn't apply. When you omit `precondition`, the update is unconditional.